**Fetching the matching `ant` binary during an image build**

An image for self-hosted Claude Managed Agents (beta) sandboxes that a spawn script launches must contain the `ant` CLI. Anthropic's example build downloads a Linux release archive from the `anthropics/anthropic-cli` GitHub releases with `curl` and pipes it to `tar`. It falls back to the `amd64` archive unless the build targets `arm64`, a choice made by testing the `TARGETARCH` build argument. The release number comes from `ARG ANT_VERSION=2.24.0`.

```dockerfile
FROM your-base-image
ARG ANT_VERSION=2.24.0
ARG TARGETARCH
RUN ARCH=$([ "$TARGETARCH" = "arm64" ] && echo arm64 || echo amd64) && \
    curl -fsSL "https://github.com/anthropics/anthropic-cli/releases/download/v${ANT_VERSION}/ant_${ANT_VERSION}_linux_${ARCH}.tar.gz" \
    | tar -xz -C /usr/local/bin ant
```